**What counts as political bias in an AI model?**

*Need a working definition. Does it only count if the model refuses to answer?*

Refusal is just one version. Anthropic, which develops Claude, defines political bias in AI as a model favoring one political perspective over another. The obvious case is a model that declines to explain one side of an issue when asked. The subtle case is a model that answers both sides but gives one viewpoint a more detailed answer than the other. Suppose that you ask an assistant for the arguments for and against a policy, and it writes a thorough case for one position and two thin sentences for the other. That imbalance fits the definition even though nothing was refused.